**Session shows `Skipped` for a repo. Where's the actual error?**

*Claude Code self-hosted environment. One repository got a `Skipped` step that mentions the checkout hook. I need the reason.*

Open the runner's log and find the `[runner:warn] checkout hook failed` line, which carries the failure detail. A `Skipped` step appears when the `checkout` lifecycle hook, the script that replaces the runner's built-in clone and fetch, fails for a repository the session only reads from. The runner drops that repository and carries on with the remaining ones, unless none are left, in which case the session fails. Self-hosted environments, where you deploy the runner yourself, are in public beta on Team and Enterprise plans.